A developer at a physical-therapy software company has been told to get HIPAA-ready access to the Claude API, and expects to spend weeks emailing paperwork back and forth.

Eligible organizations can turn on HIPAA readiness themselves in the Claude Console. An organization admin opens the Data privacy page at `platform.claude.com/data-controls/privacy`, reviews Anthropic's standard BAA (the agreement executed to enable HIPAA readiness), and executes it there.

The step belongs to an organization admin. If the developer cannot open the page or does not see the option, she should ask an admin to enable HIPAA readiness for her. A different route applies when the company requires a negotiated BAA instead of the standard one: in that case it contacts the Anthropic sales team at https://claude.com/contact-sales.